**My helper script appends `-v1` to every Claude model ID on Amazon Bedrock, since they all end that way. That's still the convention, isn't it?**

It isn't anymore. The last Bedrock model ID with the `-v1` suffix belongs to Claude Opus 4.6, which is `anthropic.claude-opus-4-6-v1`. Anthropic stopped using the suffix beginning with Claude Sonnet 4.6, whose ID is simply `anthropic.claude-sonnet-4-6`.

So two models numbered 4.6 differ on this point: Opus 4.6 has the suffix and Sonnet 4.6 doesn't. IDs such as `anthropic.claude-opus-4-7`, `anthropic.claude-opus-4-8`, `anthropic.claude-sonnet-5` and `anthropic.claude-opus-5` have no suffix either. Your script should stop appending it across the board and treat Claude Opus 4.6 as the exception among dateless IDs.